**Q:** Our codebase is full of comments that describe what the code did ages ago. Does Anthropic's PR Review Toolkit have anything for that?

**A:** Yes, the `comment-analyzer` agent in the PR Review Toolkit plugin focuses on code comment accuracy and maintainability. It checks whether comments match the actual code and whether documentation is complete, and it looks for comment rot and technical debt as well as misleading or outdated comments. The agent is meant for three situations: after you add documentation, before you finalize a pull request that changes comments, and when you review existing comments. Your case is the third. The plugin's README lists these example triggers:

```
"Check if the comments are accurate"
"Review the documentation I added"
"Analyze comments for technical debt"
```